Sending a prompt remains the user's action even when the wording came from a suggestion. Picking an item such as "do the same for the settings page" places it in the prompt box as a draft and goes no further; submission happens when the user presses Enter. This is how the next-steps plugin in anthropics/claude-plugins-community works, and its documentation says that it never submits by itself.